`rating` `failed` in a Compliance API Security posture response does not always match a Failed label on the Security posture page. When an automatic control's check fails and a Completed attestation is in effect, the page shows Passed while the API says `failed`, so API figures can show more failures and fewer passes. Controls attested as Failed (`control_failed`) are rated `failed` too. On the other side, `passed` includes accepted risks in effect, marked by `status` `failed_check_accepted_risk` or `attested_accepted_risk`.